To save time, a school district technician named Walt baked Claude Desktop's `configLibrary/` directory from his own account into a disk image. On the newly imaged laptops, the app shows the banner **Claude can’t read your saved key** and starts no sessions.

Copying those files, whether in a setup script, disk image, or profile template, is not the way to set up Claude Desktop for third-party inference on another device or user account. Where the app can use the device's secure storage, the API key in them is encrypted for the OS user account that saved it (before Claude Desktop 4.4212.0, it was unencrypted). Each affected user must enter the key and restart the app. For future laptops, Walt uses the **Export** menu of the in-app configuration window, which generates deployment artifacts for a fleet.